A reporter is checking a colleague's graphic before publication. The bars compare two cities' rents, and one bar looks three times taller, although the rents differ only slightly. The vertical axis starts well above zero.

That chart would break the first accuracy rule in the create-viz skill, which Anthropic's Data Analyst plugin uses to generate charts with Python. The skill sets four such rules for Claude:

- The y-axis starts at zero for bar charts.
- There are no misleading axis breaks without clear notation.
- Scales stay consistent when comparing panels.
- Precision is appropriate, with the instruction "don't show 10 decimal places".

The zero-baseline rule is stated specifically for bar charts. If the reporter rebuilds the graphic through `/create-viz` with one panel per city, the third rule also applies, and both panels share the same scale.